**Our Electron app has Zoom Meeting SDK callbacks scattered across many files, and failures are hard to trace. How does the Zoom plugin suggest structuring this?**

The partner-built Zoom plugin in Anthropic's knowledge-work-plugins repository makes three implementation recommendations for Meeting SDK Electron apps. For scattered callbacks, it says to centralize callback routing in one internal event bus. To reduce invocation mistakes, it recommends typed wrapper methods for each module. For tracing failures, its advice is to log SDK return codes consistently, so that they are usable for diagnostics. These recommendations appear in the plugin's Electron architecture guide, which describes the wrapper as a service + controller + event callback model.